**Q: What shows up at the very top of a Sales/BD tear sheet from the S&P Global plugin?**

The Company Header, a single horizontal band for identifying the prospect. It shows the company name in large bold type, headquarters (HQ), industry or sector, employees, and latest annual revenue rounded to the nearest $B or $M. It adds fiscal-year (FY) revenue guidance if earnings data provides it, plus one headline key financial metric such as adjusted earnings per share (EPS) or EBITDA margin. Three fields appear only for public companies: ticker and exchange, market cap, and FY EPS or EPS guidance. Enterprise value and beta are left out, because the tear-sheet skill's reference says a sales audience doesn't need them.